To find the QC summary after a run, open `multiqc_report.html` inside the `multiqc/` folder. Alignments are the `*.bam` files under `star_salmon/`, where they sit beside two tables, `salmon.merged.gene_counts.tsv` and `salmon.merged.gene_tpm.tsv`. A `pipeline_info/` folder completes the set. These three folders make up the `results/` directory of nf-core/rnaseq 3.22.2, as shown by the nextflow-development skill of Anthropic's Bio-Research plugin.